**Statuses after an app review cancels a connector request**

*Q: OAuth app edit triggered a review, connector request got canceled. What status will the connectors show?*

Either **Test link only** or **Not approved**. Those are the two statuses that connectors return to when a change to the OAuth app starts a review and cancels their open review request. Connectors are listed under **Connectors** on the app's **Settings** tab in the Claude Console.

This applies to sign-up from your connector, where a dialog box in Claude offers **Continue with Claude** to people who add your connector. Once the app's review ends, request the connector review again. Signing in with Claude is a Beta Service, and this behavior might change.